**Q: Is there something in the Claude marketplace for booking tours when I travel?**

Yes. The Claude marketplace on claude.com lists a plugin called GetYourGuide, and its tagline is "Book Tours & Activities". You can add it to Claude, and the listing page has an "Add to Claude" link for that purpose. GetYourGuide's description on that page presents the plugin as a way to plan a trip and explore experiences at a destination, and it mentions expert-guided tours in cities like Paris, Dubai, New York and Berlin.